The `New` method on `client.Messages` is the call that sends a message in the Claude API Go SDK. Its first argument is a context, such as `context.Background()`, and its second is an `anthropic.MessageNewParams` struct that describes the request. Two values come back: the response and an error. A basic request fills in three struct fields, `Model`, `MaxTokens` and `Messages`. Here `client` is a value created by `anthropic.NewClient()`.

```go
response, err := client.Messages.New(context.Background(), anthropic.MessageNewParams{
    Model:     "claude-opus-5-6",
    MaxTokens: 16000,
    Messages: []anthropic.MessageParam{
        anthropic.NewUserMessage(anthropic.NewTextBlock("Name three primary colors.")),
    },
})
```